An IT administrator at an architecture firm is about to switch on an AI system for staff. The setup question in front of him is whether interns, designers and partners should all get the same reach.

Anthropic's Enterprise AI Transformation Guide handles this under access controls, one of four critical components of its AI governance framework, alongside usage guidelines, quality standards and compliance protocols. Access controls determine two things: who can use AI systems, and what data they can access. The method the guide describes is role-based permissions, aligned with job responsibilities and with information sensitivity levels. Following it, the administrator would assign permissions by role, checking each against what the job involves and how sensitive the information is. The guide's aim for governance is balancing protection with productivity.